`mcpScheduledTaskApprovalLifetimeDays` with the value `0` means that no approval counts for file exchange by scheduled tasks in Claude Desktop on 3P 19.56994.0 or later. As a result, runs that nobody attends exchange no files with managed MCP servers, the connectors that an organization deploys to its users' devices. Files that a tool returns inside its result fall outside this approval rule. From version 20.10192.0, a user who is at the computer during a run can still allow files in that run.